`sshHostCommands`, the setting for Claude Desktop SSH connections whose host comes from a command, could not be added with the Edit tool before Claude Code v2.1.307. On those versions, the tool refused a change that added the key to a valid settings file and gave the error `Unrecognized field: sshHostCommands`. The workaround is to add the key in a text editor, since Claude Code loads a file that holds it. In Desktop, check the Code tab's Claude Code version, because your terminal's version isn't the one that counts.